The general counsel of a small logistics company sends one letter demanding an overdue payment and another warning a supplier to fix a contract breach. He wonders whether the more serious one needs a different process. In the `litigation-legal` plugin of Anthropic's claude-for-legal repository, it does not. Every demand letter has the same workflow shape:

intake → draft → send → checklist

Intake gathers context, strategy, leverage and privilege filters. The letter is then drafted and sent, and a post-send checklist covers delivery, copies, calendared deadlines and follow-up. The shape holds regardless of whether the letter later becomes a matter, meaning a dispute tracked in the portfolio log. That common shape is one of the reasons the plugin keeps demand letters in `demand-letters/`, separate from `matters/`.